## Troubleshooting: MCP authorization is rejected after an SDK upgrade

**Background.** SEP-2468 is a Model Context Protocol (MCP) proposal created 2026-03-25, now Final and kept as a historical record; the current MCP specification holds the authoritative requirements. It has clients validate `iss`, a parameter in the authorization response that names the issuing authorization server.

**Symptom 1: the callback delivers a `code`, but the flow is rejected.**
Check whether the authorization server's metadata contains this setting:

```
authorization_response_iss_parameter_supported: true
```

When it does, and your host application's callback handler forwards only `code` to the MCP SDK, the SDK never receives `iss`. The Go SDK and TypeScript SDK reference implementations note the expected issuer ahead of the redirect, compare whatever `iss` comes back, and treat a missing value as grounds for rejection only when the server advertises support. The fix is to read `iss` from the redirect URI along with `code` and pass both to the SDK. Rejections continue until the host does that.

**Symptom 2: one authorization server fails while another still works.**
This split can be expected. Authorization servers that do not advertise the setting are unaffected by the missing-`iss` rejection, so an unchanged callback handler keeps working against them.

**Symptom 3: an issuer problem appears during metadata handling.**
The proposal is accompanied by a requirement to validate authorization server metadata per RFC 8414 Section 3.3. That rule is not new; it restates a MUST that the RFC already contained. A client that had not been enforcing it may expose an issuer misconfiguration that was latent until the upgrade, so review the issuer configuration when this appears.